A ferry operator's service drafts delay announcements with Claude, and its failure handling is a regular expression, `/rate|limit|too many/i`, tested against the wording of whatever was thrown.

The Claude TypeScript SDK (`@anthropic-ai/sdk`) makes that guesswork unnecessary, and error messages should never be checked by string matching. It throws typed exception classes, which are reachable on the default `Anthropic` import, so a `catch` block identifies a failure by asking which class it belongs to:

```typescript
import Anthropic from "@anthropic-ai/sdk";

const client = new Anthropic();

try {
  const response = await client.messages.create({
    model: "claude-opus-5-6",
    max_tokens: 16000,
    messages: [{ role: "user", content: "Announce a 20-minute delay." }],
  });
} catch (error) {
  if (error instanceof Anthropic.RateLimitError) {
    console.error("Rate limited - retry later");
  } else if (error instanceof Anthropic.APIError) {
    console.error(`API error ${error.status}:`, error.message);
  }
}
```

`error.message` remains useful for logging, while `instanceof` decides which branch runs. Specific classes are tested before the general `Anthropic.APIError`.